**Can my setup script clean up a bucket registration it no longer needs? I'm using the Python SDK with Google Cloud Storage.**

Yes, provided no workspace has ever used it. In Enterprise Frontier Safeguards (beta), the registration is an External Storage, Anthropic's record of your customer-owned bucket. A never-used record has the status `pending_configuration` or `available`, and the Admin API can delete it:

```python
import anthropic

client = anthropic.Anthropic()

deleted = client.beta.organization.external_storage.delete(
    "estrg_01SDCCSbTxrXDpWc1phhtcfK"
)

print(f"id: {deleted.id}")
```

Anthropic removes the record at once. The call leaves the bucket and Anthropic's grants in your Google Cloud project.